`access_token_updated` is an optional boolean on the Claude Compliance API activity `gitlab_configuration_updated`, and it says whether the access token of a self-managed GitLab configuration was replaced in that update. The activity, listed by `GET /v1/compliance/activities`, never records secret credentials, only whether they were replaced. It has another optional boolean, `custom_ca_certificate_updated`. The `hostname` field gives the GitLab instance's hostname, which is immutable and is included for context.